**Q: What files does asset-comps enumeration produce, and does it move on to the next phase by itself?**

Enumeration, Phase 1 of the asset-comps skill in Anthropic's anthropics/life-sciences repository, has Claude create a `<workdir>/waypoints` directory and write `waypoints/enumeration.json`, which lists all the competitors found. The schema for that file is in `waypoint-schemas.md`.

The move to the next phase waits on the user. The skill tells Claude to checkpoint with the user before proceeding to Phase 2. Only once the user continues is `waypoints/progress.json` updated with the new phase value:

```
current_phase="research"
```

The order is directory, competitor file, checkpoint, then the progress update.